**Environment key vs. work secret on self-hosted Claude Managed Agents: same token, two names?**

Two different credentials. They differ in who creates them and how far they reach.

`ANTHROPIC_ENVIRONMENT_KEY` (format `sk-ant-oat01-...`) is one you generate in the Console. Its scope is a single environment's work queue, the queue your worker long-polls for jobs.

The work-item `secret`, exposed as `ANTHROPIC_WORK_SECRET`, is never generated by you. Anthropic issues it on each claimed work item, and its scope is one session: posting that session's events and reading or writing the memory stores attached to it.

Handle them differently as a result. The environment key belongs in a secrets manager and gets rotated on exposure. The work secret goes only to the sandbox serving its session.